Rafael is setting Claude up to look after his team's checkout API. He has an aim (keep it fast) and a list of house rules, such as which branch to target, and isn't sure where each belongs.

He's creating a Claude Code project, in public beta on Pro, Max, Ultra, Team, and Enterprise plans. In the **New project** dialog, **Name** sets how the project appears in the **Projects** list. The optional **What do you want to work on?** field takes one line that becomes the project's goal, such as "Hold p95 API latency under 200 ms", and Claude in the conversation works toward it. If he skips it, he can add a goal later in **Project settings > Memory**.

The house rules are standing rules for threads, the project's worker sessions. They go in project instructions, set after the project exists.